`references/sweep.md` is the file that Anthropic's eval-audit-and-sweep skill tells Claude to read before acting on Phase 2, the sweep of an eval across models and parameters. It covers choosing the grid, instrumenting per-cell metrics, plotting, and stating a one-sentence recommendation. Where companion files exist for a specific harness, `references/sweep.md` links out to them.